**Reading the Check Server's Tool Names: A Comparison by Verb**

The tools shown on the Claude marketplace listing for Check, a US payroll infrastructure platform, mostly begin with a verb and end with a target. Sorting several of the families by that opening word shows how they differ.

| Prefix | Payroll and payments | Tax |
|---|---|---|
| `approve_` | `approve_payroll`, `approve_external_payroll` | none shown |
| `bulk_` | `bulk_update_payroll_items`, `bulk_delete_payroll_items` | `bulk_get_employee_tax_param_settings`, `bulk_update_employee_tax_param_settings`, `bulk_update_exemptible_taxes` |
| `cancel_` | `cancel_payment` | none shown |
| `create_` | none shown | `create_company_tax_elections` |

Among the bulk tools displayed, payroll items have an update and a delete, while employee tax parameter settings have a get and an update. Exemptible taxes appear with an update alone.

The `create_` family is the largest one displayed. Beyond the tax elections tool in the table, it has nine members. Four start with the word company: `create_company`, `create_company_group`, `create_company_benefit` and `create_company_provided_document`. The other five are `create_contractor`, `create_bank_account`, `create_benefit`, `create_communication` and `create_component`.

A last group stands apart because its targets are the server's own tools. These are `search_tools`, `list_toolsets` and `run_tool`, which head the list on the Check listing. A toolset, the word in the second name, is a group of tools on the server.